**Q: Since updating Claude Code, Bazel rebuilds every time I build after Claude does, and again when Claude builds after me. What changed?**

The likely cause is `PATH`. Claude Code 2.1.347 (December 14, 2026) changed Claude's `PATH` to support its new `rm` check, which on macOS, Linux and WSL refuses to delete your home folder, the whole disk or a top-level system folder. If Bazel 8 or earlier rebuilds as you and Claude take turns, set both of these options in Bazel's config, replacing the placeholder with your own `PATH` value:

```
--action_env=PATH=<your PATH>
--host_action_env=PATH=<your PATH>
```

This advice was given for Bazel 8 and earlier, and it names both flags, so set the two together.